Hard deletion through the Compliance API is permanent as far as that API is concerned, and it offers no recovery for three other cases either: chat content that a user deleted in claude.ai, remote sessions (sessions that run in the cloud) that were deleted, and content that the organization's retention policy removed. Whatever has to be kept must be exported while it still exists.